Before a planning meeting, engineering manager Priya needs to size a task: how many different Zoom calls would her team have to wrap to cover QoS summaries for meetings, webinars and sessions?

The answer is three. The QSS reference in the partner-built Zoom plugin for Claude (`skills/rest-api/references/qss.md` in the repository anthropics/knowledge-work-plugins) lists 3 endpoint operations on 3 path templates for the Zoom QSS API. All are GET requests that return QoS summaries. They are grouped under 2 tags, the labels that organize the operations. Dashboards has 2 operations, for meeting participants and webinar participants, and Video SDK Sessions has 1, for session users:

```
GET /metrics/meetings/{meetingId}/participants/qos_summary
GET /metrics/webinars/{webinarId}/participants/qos_summary
GET /videosdk/sessions/{sessionId}/users/qos_summary
```

Priya can plan for three GET calls, each with one identifier in its path.